While reading logs from his analytics dashboard assistant, a developer sees Claude sending strings full of dots, asterisks and vertical bars before it calls any of his tools. He wonders whether something is garbled.

Those strings are searches made through the regex variant of the Claude API's tool search tool, `tool_search_tool_regex_20251119`. On Claude 4.5 and later models, which support it, Claude finds tools in the catalog by writing Python `re.search()` patterns. Three common shapes explain most of the syntax:

- `"weather"` is a plain word. It matches tool names and descriptions that contain "weather".
- `"get_.*_data"` fixes the start and end and lets the middle vary, so both `get_user_data` and `get_weather_data` match.
- `"database.*query|query.*database"` offers two alternatives, catching the two words in either order.

Each pattern shows up in the response under the `pattern` key in the `input` of a `server_tool_use` block.